Students using a language-tutoring app chat with Claude for an hour at a time. The app keeps the transcript and uploads all of it to the Claude API with each new sentence, so the request grows throughout the lesson.

Message threads are the Claude API lever for a long, growing conversation that is uploaded again on every call. They are used on top of prompt caching, so the developer keeps caching in place and adds threads to it.

Before adopting them, the developer checks the app against three cases where message threads don't fit. One-call tasks, such as the app's single-word dictionary lookup, are the first. Code that rewrites conversation history is the second, for instance if the app edits earlier turns before sending. The third is a workload that needs context editing or compaction. A tutoring chat that only appends turns and needs neither feature is a candidate.